# Mod failures in Claude Code before and after v2.1.289 and v2.1.290

Three behaviors of Claude Code mods depend on the version in use, which matters when reading a bug report from someone on an older release.

## Errors while drawing

A mod's `ui.render` hook returns a tree of elements for a render site, a place in the interface such as `ToolUse`. If Claude Code hits an error while drawing that tree, or while drawing the site from the `props` that the hook passed to `next`, it writes:

```text
first-mod: ui.render (ToolUse) threw while drawn: <error>; the engine drew its own
```

The closing words mean the site falls back to Claude Code's usual content. The author reads the error and corrects the value in the hook that caused it.

Before v2.1.289, this error in a transcript row ended the session with `Claude Code exited after an unrecoverable interface error`.

## A `Client` error with no message

When a mod's `Client` fails on an error that carries no text, such as `throw new Error()`, the line in its place says so:

```text
my-mod: Client client/spinner.js: the module failed without a message
```

Releases before v2.1.289 gave `Error` as the reason instead. The remedy is to find the throw in the `Client`'s code and add a message, which the line then displays.

## Toasts raised close together

Before v2.1.290, Claude Code discarded a mod's `$.ui.toast` notification if it came within two seconds of the last toast shown for that mod. The debug log line for the discarded toast said `within 2000ms of the last; dropped`.

| Text in the report | Release it points to |
| :- | :- |
| `Error` as the reason for a bare `Client` throw | Before v2.1.289 |
| `within 2000ms of the last; dropped` | Before v2.1.290 |